**How should I annotate function signatures that pass Claude requests, responses and tool definitions around? I was about to write interfaces that mirror the JSON.**

Skip those interfaces, because the Claude TypeScript SDK already ships types for the API's data structures. Use them everywhere and don't redefine equivalents. Three common ones are `Anthropic.MessageParam` for an entry in `messages`, `Anthropic.Message` for the message that comes back, and `Anthropic.Tool` for a tool. A conversation history is `Anthropic.MessageParam[]`.

```typescript
import Anthropic from "@anthropic-ai/sdk";

const client = new Anthropic();

async function ask(history: Anthropic.MessageParam[]): Promise<Anthropic.Message> {
  return client.messages.create({
    model: "claude-opus-5-6",
    max_tokens: 16000,
    messages: history,
  });
}
```

The same `Anthropic` import gives you both the client class and the types.